One colleague may only need to read or comment on a doc, while another needs to update and edit it. Claude handles this per person: when sharing a doc artifact, the user adds people from their own organization and chooses how much access each one gets. These choices are the artifact's access levels, which span viewer to editor, and sharing itself depends on the user's plan.